**Keeping a scratch table alive between calls**

A data scientist builds a temporary table in one Amazon Redshift request and wants to query it in several later requests, with her schema search path still set.

The Amazon Redshift Data API supports this through sessions, described in the redshift-api skill reference of Anthropic's claude-tag-plugins repository. Passing `SessionKeepAliveSeconds` on `ExecuteStatement` or `BatchExecuteStatement` opens a reusable session, and the response carries a `SessionId`:

```json
{"ClusterIdentifier": "my-cluster", "Database": "dev", "DbUser": "me", "Sql": "CREATE TEMP TABLE tmp AS SELECT 1", "SessionKeepAliveSeconds": 300}
```

Later calls that pass the same `SessionId` reuse the connection, so temp tables and settings such as `SET search_path` and `SET statement_timeout` persist. The connection fields may be omitted on those calls, since the session implies them:

```json
{"SessionId": "...", "Sql": "SELECT * FROM tmp"}
```

A session runs one query at a time, so she waits for the first statement to finish before sending the second.